The verification step for the Claude Tag Asana connector is a single question to Claude. Go to a channel where the connector is on, start a new thread, and send:

```text
@Claude what can you access from this channel?
```

Once the connector is live, Asana shows up in the list that Claude returns. A new thread suits this check because new threads pick up the connector on their own.